The "When we are the processor (customer DPAs)" table in the practice profile template of Anthropic's privacy-legal plugin (claude-for-legal repository) covers six data processing agreement terms: audit rights, breach notification, subprocessor changes, data location, deletion on termination, and liability for data. Its "Never" column comes with placeholder examples, in the same order: on-site audits without notice, breach windows tighter than the team can meet, approval required per subprocessor, a hard commitment to a single data center, immediate deletion, and uncapped liability.